**Managing conversations in Claude for iOS and Claude for Android: a comparison**

Anthropic's two mobile apps share a store name. Claude for iOS appears on the App Store as "Claude by Anthropic," and Claude for Android appears on Google Play under the same title. Their conversation controls differ, and the table shows how for consumer plans such as Claude Free and Claude Pro.

| | Claude for iOS | Claude for Android |
|---|---|---|
| Menu for the open conversation | "⋯" button, top right corner | "⋮" menu, top right |
| Use that menu to | Tap "Delete," then confirm | Tap "Rename" or "Delete" |
| Touch and hold in the chat list | Leads to "Rename" or "Delete" for that conversation | Selects the conversation for deleting several at once |

The touch-and-hold gesture is the main difference. On iOS, open the chat list, tapping "View all" or "Show more" if the conversation isn't in the side menu. Touch and hold it, then tap "Rename" or "Delete."

On Android, the same gesture begins a multiple selection. Open the side menu and tap "Chats," "All chats," or "View all," or tap "Search" when none of those appears. Touch and hold one conversation to select it, tap any others to add them, and tap the trash icon.

Both apps ask for confirmation before deleting. After choosing "Delete" from the iOS chat list or the Android "⋮" menu, tap "Delete" again in the prompt. After the Android trash icon, tap "Delete" in the prompt.